`prefix_diff.py` is run with `python3` on a `.jsonl` capture that holds one Claude API conversation, one request body per line in send order:

```text
python3 shared/preserved-thinking-migration/prefix_diff.py captures/conversation-0001.jsonl
```

It compares every request with the one that follows. A pair is reported as `MATCH`, or as `MISMATCH` together with a verdict in the API's vocabulary and an attribution line naming the site and first changed character. The script serves models with preserved thinking, such as Claude Mythos 5.1, where editing already-sent content invalidates later `thinking` blocks.